**Annotated request pair: a streaming turn and its cache keep-alive on Claude Fable 5.1**

A writing assistant on the Claude API streams its replies, and its users often stop for ten or fifteen minutes to read. On Claude Fable 5.1, as on Claude Fable 5.2 and the Mythos counterparts, the usual low-cost way to cover pauses of 5-60 minutes is to leave the prompt cache on its default 5-minute TTL (time to live) and refresh it with keep-alive requests instead of paying the 2x write for the 1-hour TTL. That advantage holds unless pauses regularly approach an hour.

The relevant fields of the normal turn:

```json
"stream": true,
"system": [
  {"type": "text", "text": "<large shared prompt>", "cache_control": {"type": "ephemeral"}}
]
```

The same fields in the keep-alive, which otherwise repeats the previous request:

```json
"max_tokens": 0,
"stream": false,
"system": [
  {"type": "text", "text": "<large shared prompt>", "cache_control": {"type": "ephemeral"}}
]
```

**`max_tokens: 0`.** Sent while the user is idle and shortly before the entry would expire, the request renews the timer. It produces no output tokens and is billed as a cheap cache read.

**`stream` off.** The combination of `max_tokens: 0` and `stream: true` is rejected. Dropping streaming for this one call costs nothing, since streaming is a transport option and plays no part in the cached prefix.

**What else can block it.** Two more rejected combinations can arise on these models: structured outputs and Message Batches. Requests that need either should use the 1-hour TTL. Forced `tool_choice` and `thinking.type: "enabled"` already return 400 errors on these models, so a working request never carries them into a keep-alive.